**Q: I added `permissions.workingDirectoriesExclude` to my project settings file, and my Claude Agent SDK for TypeScript app ignores it. Did I misspell it?**

The name is correct, but a project settings file is not a place where it is read. `permissions.workingDirectoriesExclude` is read only from `--settings` and from settings that the host sends, so move it to one of those two.

Version 0.3.329 of the SDK added it to the `Settings` type. It holds paths that the working-directory read and write blocks treat as outside the working directory. Once a path is listed through `--settings` or host-sent settings, those blocks handle it as an outside path.